**I put `disable_parallel_tool_use` at the top level of my Messages API request. Is that the right spot, and does Managed Agents have the same switch?**

It belongs inside the `tool_choice` object and is not a top-level parameter. Parallel tool use, where Claude calls several tools in one response, is on by default in the Messages API. In the Python SDK, this argument to `client.messages.create` turns it off:

```python
tool_choice={"type": "auto", "disable_parallel_tool_use": True},
```

With type `auto`, Claude calls at most one tool per response and can still answer in plain text. With `any` or `tool`, it calls exactly one, and models without forced tool use return a 400 error for those two types.

Managed Agents works differently: parallel tool use is always on there. That support is in beta.